**The Mythos version that both Bedrock entries share**

Each Bedrock entry names two Mythos versions for background compaction (a beta that builds a summary alongside a live Messages API conversation), and the pairs differ. Amazon Bedrock omits Claude Mythos 5.2, while Amazon Bedrock (bedrock-runtime) omits Claude Mythos 5. The Claude API, Google Cloud (Google managed) and Microsoft Foundry (hosted on Anthropic) include 5.2, 5.1 and 5 alike, whereas Claude Platform on AWS and Microsoft Foundry (hosted on Azure) have none. The version common to both Bedrock entries is Claude Mythos 5.1.